"It can't email" is too thin an explanation of why a first-version agent only drafts. A founder should hear the real arrangement: the agent writes drafts now, and sending comes later through a connector that asks before it sends. Behind this is a limit on v0, which does no sending, posting, merging or deleting in external systems. Until the founder trusts the agent, a human presses send or an `always_ask` gate stands in front of the action. This is the outputs rule, under Q4, of Anthropic's launch-your-agent skill for Claude Managed Agents.